**Telling Anthropic which customer a request is for**

A subtitle-localization service works for dozens of film distributors and tags every Claude call with a distributor name in its own logs. Those tags help the team, but they tell Anthropic nothing about who should be charged.

Linked billing, in beta on the Claude API, solves this with a user profile: a record in the developer's own Claude organization that represents one customer. A request that bills the customer carries that profile's ID, and the ID is how Anthropic identifies whom to bill. With the Python SDK, a profile is created like this:

```python
client = anthropic.Anthropic()

profile = client.user_profiles.create(
    name="Northlight Film Distribution",
    external_user_details={"reference_id": "dist_0042"},
)

print(profile.id)
```

Store the returned ID with the distributor's record, because every create request makes a new profile. The distributor must also approve the service's OAuth app before the profile can bill its organization.